Ruth runs online author talks for a library network and plans to capture live media from everyone present, including the audience. Her developer tells her the result depends on which Zoom product hosts the event.

The comparison in the Zoom plugin for Claude backs this up. It describes RTMS, the Zoom flow that streams media from a meeting, webinar or Video SDK session to a server. For Meetings, RTMS covers all participants, and the same holds for Video SDK sessions. Webinars are different: panelists have full streams, and attendees may not. If Ruth hosts the talk as a webinar, she can expect full streams from the author and any other panelists, but she cannot count on streams from attendees. Hosting it as a meeting is the choice that covers all participants.